**Proving where an MCP tunnel artifact came from**

To confirm that a Claude Enterprise MCP tunnel release was signed by Anthropic's workflow, each of three references gets two checks with the same identity and issuer flags. The references, under `us-docker.pkg.dev/anthropic-public-registry/`, are `charts/tunnel@<chart-digest>`, `images/tunnel-gateway@<gateway-digest>` and `images/tunnel-client@<client-digest>`. For the chart, in bash or zsh:

```bash
REF='us-docker.pkg.dev/anthropic-public-registry/charts/tunnel@<chart-digest>'
ID='^https://github\.com/anthropics/(mcp-gateway|tunnel)/\.github/workflows/publish\.yml@refs/heads/main$'
cosign verify --certificate-identity-regexp "$ID" \
  --certificate-oidc-issuer https://token.actions.githubusercontent.com "$REF"
cosign verify-attestation --type slsaprovenance1 --certificate-identity-regexp "$ID" \
  --certificate-oidc-issuer https://token.actions.githubusercontent.com "$REF"
```

Repeat both commands for the two images, substituting digests from the MCP tunnel releases page. The tool must be cosign 3 or later.